An accountant caring for his elderly father has a short list of nearby heart doctors and no sense of how to choose among them. One is close, another seems more experienced, and he worries about cost. The Vital Care Finder plugin, available in the Claude marketplace, lets him weigh nearby providers against each other on seven points: distance, ratings, areas of clinical focus, insurance match, relative cost indicators, experience, and location details. The cost information comes as relative indicators, which show how providers compare with one another. Insurance match helps with his father's plan, though Vital Care Finder does not guarantee coverage, so he should still confirm network status and benefits with the provider and the insurer.